A platform engineer at a media company keeps a wiki page of his organization's Workspace rules and updates it by hand whenever a colleague mentions a change. The page keeps drifting out of date.

The Compliance API can feed it instead. In `GET /v1/compliance/activities`, the activity type `org_workspace_policy_updated` (response object `OrgWorkspacePolicyUpdated`) records that an organization updated its Workspace Policy. Four members describe the policy as it stands after the update: `external_key`, `human_review`, `safeguards_storage` and `transcripts_storage`.

```
GET /v1/compliance/activities?activity_types[]=org_workspace_policy_updated
```

His parser has to allow for gaps. A member appears only when the organization is enabled for it, so an activity may lack some of the four, and each is optional and nullable. The values reflect the state after the update, not the state before it. He should also keep paging until `has_more` is `false`, because a page can hold fewer than `limit` activities.